`tool_use` is the only stop reason at which an application should run tools under Claude's strict tool use (`strict: true` on a tool). When a response stops early, a strict tool call that doesn't match its schema is left out, and so are the calls that follow it. On a streamed response, the block for that call can stay open.